When Claude cannot read the transcript of a Teams meeting for a work or school account, Microsoft's default may be the reason: apps are not given access to those transcripts. The person who can change that is a Teams administrator, to whom the user sends Claude's support note on transcript access. Reading transcripts and reviewing meeting information make up the Teams Calendar service of the Microsoft 365 connector, which writes nothing to Teams Calendar.